**Page size when listing federation issuers**

Twenty results per page is what the Claude API uses when you list your organization's federation issuers without specifying a size. Any page size from 1 up to 100 can be chosen instead. An organization with more than 100 issuers therefore has to fetch several pages, following the `next_page` cursor in each response. The setting that picks the size is the optional `limit` query parameter of List Federation Issuers (`GET /v1/organizations/federation_issuers`).